**Troubleshooting: file frame counts don't match uploads**

*Applies to Inference hooks (Claude Enterprise) with file checks, which are in beta. A file frame is the request that Anthropic sends your AI security server for a verdict on an upload.*

**More frames than files.** This is normal. A single file can arrive in separate frames, each with its own `request_id` and verdict, and nothing ties them together. A document attached in a chat or a project can produce two, and uploading the same file again creates another. Decide from the frame's contents alone so that the same file gets the same answer.

**A familiar name with an unfamiliar size or type.** The upload may be replacing a stored file. In that case `file_name` is the stored file's name, while the other fields of `file` describe the incoming one. The frame has no marker that separates a replacement from a new upload.

**An upload with no frame.** Anthropic can refuse a file without asking you, for example when it is over your size limit. It can also let one proceed without asking, for example when no file check covers it. When Anthropic has to send content and can't read the file, no frame goes out and your **Failure handling** setting decides.

**A file went through with no verdict, and the server logged `413`.** The body probably exceeded your server's limit, and many defaults are far too low. A rejected file frame counts as a webhook failure, so **Allow the request** lets the file proceed uninspected. Fix this promptly: outside shadow mode the failures feed the circuit breaker, and a trip halts prompt checks too.